**Getting an EFS bucket to the `available` status**

A status of `available` means that your Amazon S3 bucket passed Anthropic's checks and can be attached to a workspace for customer-owned storage, which stores Sealed Safety Data in your cloud account under the Enterprise Frontier Safeguards (EFS) beta. The checks cover the roles for Sealed Safety Data, the KMS key, and the bucket, and they happen during one bodiless Admin API request. That request is called activation. With the Python SDK, pass the ID of Anthropic's record of the bucket (the External Storage) to `activate`:

```python
client = anthropic.Anthropic()

storage = client.beta.organization.external_storage.activate(
    "estrg_01SDCCSbTxrXDpWc1phhtcfK"
)
print(storage.status.type)
```